A contractor is starting a fresh dashboard for a publishing house that should show the state of its MCP tunnels. He finds a code snippet that calls `GET /v1/organizations/tunnels/{tunnel_id}/certificates` and is about to copy it.

For a new integration that is the wrong starting point. The snippet uses List Tunnel Certificates, a deprecated beta endpoint of the Admin API that will be removed after a migration window. Anthropic directs new work to `/v1/tunnels` on the Claude API instead. Requests there need two things:

- the header `anthropic-beta: mcp-tunnels-2026-06-22`
- a WIF token carrying the `workspace:manage_tunnels` scope

Both differ from what the old snippet uses, namely the `mcp-tunnels-2026-05-19` header and the `org:manage_tunnels` scope. He therefore changes the path, the beta header value and the scope together when he builds on `/v1/tunnels`.